Not every Amazon Bedrock account or region has Haiku enabled. For that reason, Claude Code on the Invoke API defaults to its Sonnet model for jobs like generating a session title, even though a Haiku-class small/fast model normally handles them. Sessions that run solely on Mantle send the same jobs to the primary model. This category of work is what Claude Code calls background tasks.